An underscore in a Claude Enterprise MCP tunnel route name can make the proxy log `tls handshake failed` on each request, because a wildcard certificate doesn't cover an underscore. Rename the route with hyphens and apply the change. The connector URL changes along with the route name, so finish by adding the connector with the new URL.